The events coordinator at a nonprofit keeps a spreadsheet of people to sign up for a Zoom webinar. He wants them added in bulk, and he also wants to edit the sign-up form and change where each person stands. A volunteer developer has to work out the permissions.

She finds them in the granular scopes reference of the Zoom plugin in Anthropic's knowledge-work-plugins repository, which pairs Zoom API endpoints with OAuth permission strings. According to that reference, the registration endpoints use these scopes:

```
List registration questions     webinar:read:list_registration_questions
Update registration questions   webinar:update:registration_question
Update registrant's status      webinar:update:registrant_status
Perform batch registration      webinar:write:batch_registrants
```

The spelling differs between the first two: the list scope ends in the plural `questions`, and the update scope ends in the singular `question`. All four are also listed with `:admin` and `:master` variants.